It took 34.88 seconds and 15,919 tokens in total for an agent on `claude-sonnet-4-6` to find which engineering team members had exceeded their Q3 travel budget. Both values describe the entire run from start to finish and were reported in a Claude Cookbook tutorial dated November 24, 2025. The agent worked against a mock team expense API and relied on Programmatic Tool Calling (PTC), in which Claude writes code that makes the tool calls within the Claude API's code execution environment.